Diego, a game developer, often codes in long stretches and keeps getting interrupted partway through the day. Before choosing between Claude's individual plans for use with Claude Code, he wants to know which kinds of caps each one has.

The limits differ by plan:

- Pro has a five-hour session limit and a weekly limit.
- Max has a five-hour session limit, a weekly limit, and a separate weekly limit for Fable.
- Ultra has a weekly limit and a separate weekly limit for Fable. Verified Ultra accounts have no five-hour session limit.

For Diego, the five-hour session limit is the source of his midday interruptions on Pro, and it remains on Max. Only a verified Ultra account is free of it, and even then the general weekly limit and the Fable weekly limit still apply.